On her first day at a new company, mobile developer Aiko started Claude Code the way she always had at home, with `--dangerously-skip-permissions`. The session opened without complaint, yet Claude Code still asked before running some commands, and she suspected a typo in the flag.

The flag was spelled correctly. Her employer's managed settings contain this:

```json
{
  "permissions": {
    "disableBypassPermissionsMode": "disable",
    "defaultMode": "acceptEdits"
  }
}
```

`--dangerously-skip-permissions` normally starts a session in `bypassPermissions` mode, where Claude Code runs everything without asking. While `permissions.disableBypassPermissionsMode` is set, Claude Code ignores that flag and opens the session in another permission mode, such as the one in `permissions.defaultMode`. The company's default here is `acceptEdits`, a mode that runs file edits and common filesystem commands such as `mkdir` and `mv` without asking.